**A call with the identity provider's administrator**

An operator of self-hosted Claude Managed Agents, upgrading from 0.16.0, phoned the colleague who runs the company's identity provider. Its `issuer_url` began with `http://`, which upgrades from 0.17.0 or earlier have to fix.

"Can I switch the `iss` claim to HTTPS tonight?" the administrator asked.

"Not alone. While `iss` and the running release's `issuer_url` differ, our server refuses all your tokens. We change them together."

"What comes first?"

"Confirm that every caller has the same subject at the HTTPS address. That's the ID our `subject_claim` setting selects. The server pairs it with the issuer entry's `name` to decide who owns a resource. If provider, `name` or subjects change, people can lose their resources or take over someone else's. If any subject differs, we stop and follow the documentation in the new archive."

"And if they match?"

"I add the HTTPS URL to every rule in our other services that matches the issuer's URL: our authorization service's rules and grants, rules on `actor_iss` in agent tokens, rules on headers filled with `from: creator_issuer`, and rules on `principal.issuer` in callback requests for short-lived tokens. A missed deny rule silently stops applying. Then comes our joint change, and last I set the same `issuer_url` in the new release's settings."

"Your second issuer is GitHub Actions. Anything there?"

"Yes. It has one `issuer_url` for all customers, like Google, so outsiders can get valid tokens and only our `roles` entries stop them. I'm changing that entry to follow the rules for providers that other organizations share."